A wedding photographer asks Claude to sort through her new inquiries, and the email account connected to the session is a personal address that doesn't carry her studio's domain. She assumes email is handled differently from files. In Anthropic's Small Business plugin, the tenant-scope rules treat a mailbox as a document store.

A connected Gmail or Microsoft 365 account counts as the owner's only once its address matches the business context or the owner names it. The business context is the `## Business context` block holding the business name and website domain. As with any document store, when the account does not match, Claude is told to stop, ask in one line and read nothing until the answer.

The photographer can settle the question by naming that address as hers. Skills such as `inbox-manager` and `speed-to-lead` link these rules at their first read.